**We want an alert when the Claude API returns 402 for a billing problem, but I can't find a billing exception in the SDKs. Our services use Java, PHP and Ruby, plus a bit of Rust.**

For a status without a dedicated class, such as 402 (`billing_error`), catch the general class for error responses and compare the status yourself:

| Anthropic SDK | Catch | Compare |
| --- | --- | --- |
| Java | `AnthropicServiceException` | `statusCode()` |
| PHP | `APIStatusException` | `status` |
| Ruby | `APIStatusError` | `status` |

In Ruby, for example:

```ruby
begin
  # Claude API call
rescue Anthropic::Errors::APIStatusError => e
  raise unless e.status == 402
  # billing or payment issue
end
```

Rust identifies statuses through `ApiErrorKind` variants instead of classes. For any status lacking a variant, match `CallError::Api(error)` and compare `error.status()`.